Setup through the Claude for Manufacturing `onboarding` skill never blocks. Every group of setup questions can be deferred. When a group is deferred, it is placed on the gaps list, the record of what is still missing, together with the names of the plugin skills that the missing information limits. The run then carries on and completes.